Deciding when a campaign is sent or an automation is activated comes after the drafts have been reviewed and edited, and it is the user who decides. This sequence is how the Claude marketplace describes Omnisend MCP, which brings Omnisend marketing work into Claude. The listing's wording is: "Review and edit your drafts, then decide when to send campaigns or activate automations."